`workspace_id` and `applies_to_all_workspaces` are the fields that settle workspace coverage when a Workload Identity Federation (WIF) federation rule is created through the Claude Admin API. A federation rule binds an identity provider (the issuer) to a service account. Sending `workspace_id` enables the new rule in that workspace at the moment of creation. The alternative is `applies_to_all_workspaces: true`. One of the two is required in every create request.